**Troubleshooting: missing, merged or stranded nodes after entity resolution with Claude**

These entries apply to the Python pipeline in the Claude Cookbook knowledge graph guide (March 23, 2026). There, `claude-sonnet-5-5` groups extracted names into clusters, a dictionary called `alias_to_canonical` maps each alias to its cluster's canonical name, and the result is loaded into a NetworkX graph `G`.

**An extracted entity is absent from the graph, with no error.**
The resolver probably left that name out of every cluster. With no entry in `alias_to_canonical`, the name is skipped silently when nodes are built. A production resolver should give every unmatched name a single-element cluster so that nothing is lost.

**A specific entity was absorbed into a broader one.**
This is over-merging. A mission such as "Gemini 12" can be folded into "Project Gemini" because their descriptions overlap. A dropped name costs a node, while an over-merge costs precision. Spot-check the cluster output for both.

**The graph falls into separate islands.**
Count the components:

```python
import networkx as nx
print(f"Connected components: {nx.number_weakly_connected_components(G)}")
```

One component indicates that resolution did its job. Fragmented islands point to variants that should have merged and did not, so compare the names on different islands.

**One organization or person appears as two nodes.**
Check that resolution ran before the graph was assembled. Raw extraction produces overlapping mentions, such as "NASA" beside "National Aeronautics and Space Administration" or "Armstrong" beside "Neil Armstrong". Loading them unresolved splits a single concept across disconnected nodes.